Strict tool use on the Claude API is adopted in three steps.

1. Write a JSON schema for the tool's `input_schema`, in standard JSON Schema format and within the subset that strict tools support.
2. Add `"strict": true` to the tool definition as a top-level property.
3. Handle the tool calls that come back. If the stop reason is `tool_use`, the `input` field of the `tool_use` block strictly follows the schema from step one, and `name` is valid.

The first two steps shape the request, and the third happens in the code that reads the response.